A developer on a podcast-production tool has an agent write show notes. After telling the agent what the finished notes should be and how they will be judged, his code sends a follow-up chat message saying "please begin", on the assumption that the agent waits for a prompt.

The follow-up is unnecessary. In Claude Managed Agents (beta), the target is set by a `user.define_outcome` event, which carries a description of the result and a rubric, the markdown criteria used for grading. The agent starts work immediately on receiving that event, and no additional user message event is required.

In Python, this single send to an existing `session` is enough, where `RUBRIC` is the markdown string:

```python
client.beta.sessions.events.send(
    session_id=session.id,
    events=[
        {
            "type": "user.define_outcome",
            "description": "Write show notes for this episode",
            "rubric": {"type": "text", "content": RUBRIC},
        }
    ],
)
```

A `user.message` event remains available later for directing the work as it progresses.